Before mapping any service to Amazon Web Services, a Google Cloud Platform (GCP) migration needs a list of what exists and a statement of what is required. The list comes from parsing Terraform files into an inventory of GCP resources, and the requirements come from a structured questionnaire. These are the Discover and Clarify phases, the first and second of five in the Migration to AWS plugin listed on claude.com.